# One flow, two wiring paths: Python and ported projects

The commerce-builder plugin for Claude Code (repository anthropics/commerce-agents) offers `/add-commerce-flow <flow-name>`, which gives an existing agent on the reference packages one more shopping or merchant flow by copying its skill, wiring its tools and writing its first eval cases. The wiring step differs by project type.

| | Python project | Ported project |
|---|---|---|
| Tool contracts | The registry is imported | Ported from `shopping-agent/core/shopping_agent/tools/registry.py` or `merchant-agent/core/merchant_agent/tools/registry.py` |
| Handlers | The executor is imported | Ported from the role's `executor.py` |
| Backend methods | Implemented in the project | Implemented in the project |

On either path, a backend method whose system is missing becomes a typed stub, which lets the flow run against stubs first.

Take `purchase-research`. Its read tools are `search_policies` for buying guides, `search_products` and `get_product_details`, plus `web_search` when `enable_web_search` is set, and it presents with `present_guide`, `present_comparison` and `present_products`. A Python team implements only the backend methods behind these tools, while a ported team also brings over their contracts and handlers. The `search-discovery` flow has a shorter list: `search_products`, `get_product_details`, `web_search` under the same setting, `present_products` and `present_comparison`.

Three wiring rules apply. A tool holds a permanent slot in the registry whatever the request, as the commerce-prompt-caching skill sets out. A write tool passes through the role's gates, and a presentation tool passes through enrichment; the commerce-trust-safety and commerce-ui-tools skills cover these two rules. A Python project receives both the gates and the enrichment with the executor that it imports.